Thinking across tool calls, where Claude reasons between the calls of a tool loop, has stable status. It is stable on the Claude API, Amazon Bedrock, Amazon Bedrock (bedrock-runtime), Claude Platform on AWS, Claude Models on Google Cloud in both the Anthropic managed and Google managed forms, and Microsoft Foundry. The feature is ZDR eligible, with restrictions that apply to Covered Models.